**My lower-cost Claude model handles routine steps well but gets stuck at the occasional hard decision. Will pairing it with a second model fix that?**

It might. That situation is the one for the advisor strategy, a multimodel setup where your working model consults a second model, the advisor, on hard decisions. The limit is that an advisor can help only when your model consults it; one that is never asked changes nothing.

Do two things first. Price the advisor's model running the task alone at low effort, so you have a single-model baseline to compare with. Also measure the consult rate, meaning how often your model calls on the advisor. Multimodel levers are narrower than prompt caching, which should be on before any other lever.